**MCP versions 2026-07-28 and 2025-11-25**

MCP has versions, and each is named by a date. Version 2026-07-28 is the one that recent releases of Claude Code ask each MCP server for, and Claude Code uses it if the server supports it. Version 2025-11-25, the one before it, is what the MCP Inspector, a testing tool for MCP servers, uses by default. The Inspector and Claude Code therefore don't always connect with the same version.